A cleanup step that filters blank content out of a conversation is a hazard for agents on Claude Sonnet 5.6. During tool use, the Messages API expects certain blocks from the model's earlier responses to come back unmodified, even when they show no text at all. These are the `thinking` blocks. A tool-use loop should neither rewrite them nor remove the empty ones; each one goes into the next request unchanged.